A bookkeeper for a marketing agency is checking costs before her team adds a GoHighLevel helper to Claude. Her question is whether each add-on from the same maker needs its own subscription.

The Claude marketplace listing for Task Manager for GoHighLevel answers this directly: "One MakeBox plan covers all the tools and all MakeBox plugins for GoHighLevel." By the listing's account, the tools that come with Task Manager for GoHighLevel, more than 700 actions across contacts, calendars, deals, invoices and other areas, sit under a single MakeBox plan. The same plan also covers the other MakeBox plugins for GoHighLevel, so she can budget for one plan rather than one per plugin.